**Leftover session files on a self-hosted runner**

*Q: I've always taken it for granted that once the Claude Code self-hosted runner cleans up a session, its files are off the disk. Is there any way to know if something was left behind?*

A: Files can remain, and the runner's log is where to check. Claude Code 2.1.359 (January 5, 2027) added a self-hosted runner log warning that names a session's files that the runner meant to delete but that may still be on disk. Because the warning lists the files by name, you can look for each one on the machine yourself. Note the wording: the files *may* still be there, so the warning is a reason to verify and not proof that they remain.